**Giving Slack, a workspace, or a channel a set of Claude Tag access**

To make a named set of connectors, repositories, allowed domains, plugins, and instructions apply to all of Slack, to a workspace, or to a channel, an Owner or a Claude Tag admin works in two steps. The set is created first, and its places are added afterward. Creation happens at `claude.ai/admin-settings/claude-tag`, under **Claude's access**, on the **Bundles** tab, because such a set is a Claude Tag bundle.